On slow satellite links, a fishing-fleet logistics tool shrinks its batch size partway through reading its Claude Managed Agents sessions. The developer assumed that a new batch size spoils the saved position, so the tool throws away its progress and starts from the top each time.

That restart is unnecessary. In the Managed Agents beta API, the saved position is a cursor, taken from `next_page` and sent back as `page`. The `limit` parameter, the maximum number of items per page, can differ between paginated requests, and so can filters:

```
GET /v1/sessions?limit=50
GET /v1/sessions?limit=10&page=<next_page value>
```

One parameter is tied to the cursor. On endpoints that support sorting, the cursor encodes `order` (`asc` or `desc`), and sending it with a different `order` returns 400.